During a code freeze, a team lead named Oskar wants his own Claude Code sessions to refuse deployment requests. His mod catches ordinary messages fine, yet typing `/deploy` sails past it every time.

The cause is how that skill is defined. Oskar's mod uses a `prompt.submit` hook, a JavaScript handler for submitted prompts that stops one by returning `{ drop: 'the reason' }`. His deploy skill sets `context: fork`, and a `prompt.submit` hook doesn't run for the `/command` of such a skill, so it never gets the chance to drop it.

The event to handle is `command.run`. When the command should be stopped, that hook returns an object with a `text` field and does not call `next`, the function that hands the event to later handlers and to Claude Code:

```javascript
return { text: 'Deploys are paused during the code freeze' }
```